**"Fields that must match" and Resumable Messages retries**

"Fields that must match" is the table that sets which request fields a fallback credit retry may alter. It also applies when a refused turn is retried on another model with Resumable Messages, a Claude API beta. Two of its rows list the editable fields: "Can change" and "Can be removed, not added". A Resumable Messages retry may change those fields as well as `resumption`, whether the other model takes over the turn or starts it again.